Finding a vulnerability, confirming that it is real, and following it through until a fix is in place: the description of Anthropic and Tenex's Cyber 101 virtual workshop attributes this sequence to Claude Security. Attendees see it in the part of the session titled "How Claude Security works," which also includes a demonstration of the Claude Security plugin.